For work on releases and builds of industrial apps, Claude can call tools named `create_release`, `edit_release`, `cancel_release`, `delete_release` and `get_build`. For the apps themselves, the available tool names include `check_app_status`, `get_app_logs`, `get_app_details`, `get_app_repository`, `create_app`, `edit_app` and `delete_app`. Both sets belong to the IronFlock connector, which links Claude to industrial machines and IoT data.